**Building a timeline of Access Transparency events. Sorting on `created_at` gives me the order things happened, yes?**

It gives you the order in which Anthropic recorded them, which is a different thing. On these Compliance API Activity Feed events, `created_at` is the time Anthropic recorded the event, and the event usually becomes visible in your feed shortly afterward, although it can take up to 2 business days. The time of the underlying action is in `accessed_at`. On an `anthropic_access` event, that field holds the moment a person at Anthropic accessed the content. On a `cmek_preserve` event, it holds the moment the content was preserved. For a timeline of views and preservations, sort on `accessed_at`.